Claude Opus 4.7 is the dividing line for token-to-word estimates, because the current Claude tokenizer arrived with that model. On the current tokenizer, 1M tokens corresponds to roughly 555k words or 2.5M Unicode characters. Models that came before Claude Opus 4.7 fit about 750k words into the same 1M tokens, and Claude Opus 4.6 is one of those earlier models.